**I figured Claude Mythos 5 must do keep-tail compaction on bedrock-runtime, since 5.1 and 5.2 do. Correct?**

That inference doesn't hold: Claude Mythos 5 isn't on the list for Amazon Bedrock (bedrock-runtime). Keep-tail compaction summarizes older turns and keeps recent ones verbatim. On bedrock-runtime it is a beta reached through the InvokeModel API, with `compact-2026-09-04` sent in the request body. The sixteen supported models are:

- Claude Fable 5.2, 5.1 and 5
- Claude Mythos 5.2 and 5.1
- Claude Opus 5.6, 5.5, 5, 4.8, 4.7 and 4.6
- Claude Sonnet 5.6, 5.5, 5 and 4.6
- Claude Haiku 5.5

Claude Mythos Preview is absent as well. Mythos 5 does appear under the separate Amazon Bedrock Messages API listing.